**Once we turn on the option to limit manual changes in Claude Tag, the Bundle repo lists are frozen to whatever our script sets. Correct?**

No, that doesn't freeze them. A Claude Tag Bundle, which can give Claude access to GitHub repositories wherever it's attached in Slack, has a write access list and a read-only list, and neither can be locked. People can edit both in claude.ai even when you limit manual changes.

Order decides the result: the later change wins. A claude.ai edit after your script runs stands, and your script's next update through the Claude Tag API (beta, Claude Enterprise organizations only) replaces each list that it sends. That update removes any repository left out of a sent list, including one that somebody added in claude.ai after you read it.